**Q: I recall that plugin-dev's validator template puts the pass or fail verdict at the very top of the report and splits violations into two levels. Do I have that right?**

You do. In system-prompt-design.md, part of Anthropic's plugin-dev toolkit, the validation agent template opens its output with the verdict. A Summary follows, then a count of violations split into Critical and Warnings, and finally Recommendations. Its quality standards require that all violations include specific locations, severity is clearly indicated, fix suggestions are provided and there are no false positives.

```markdown
## Validation Result: [PASS/FAIL]

## Summary
[Overall assessment]

## Violations Found: [count]
### Critical ([count])
- [Location]: [Issue] - [Fix]

### Warnings ([count])
- [Location]: [Issue] - [Fix]

## Recommendations
[How to fix violations]
```